A video-editing copilot lets people install effect plugins without leaving the chat. Each install gives Claude a new action to call, and updating a plugin changes an action's parameters. The developer has been rebuilding the `tools` array each time, which invalidates the entire prompt cache.

The Claude API offers another route in beta. Keep the original tools untouched and append a mid-conversation system message (`{"role": "system"}`) containing a `tool_addition` block with the tool definition. This adds a tool or changes the definition of one.

The request must carry this beta header:

```text
inline-tools-2026-09-15
```

Three limits apply. The model has to support mid-conversation system messages, which rules out Claude Sonnet 5. The platform has to accept the header. And the approach does not avoid a prompt cache miss in every case, so the developer should watch `cache_read_input_tokens` in `usage` after each install.